Delegation, Description, Discernment, and Diligence are four competencies for collaborating with AI, and together they go by the short name "4Ds". They form the core of the AI Fluency Framework. Learners meet this framework in "AI Fluency: Framework & Foundations", a Claude Academy course whose structure covers each one of the four.